`url_not_allowed` and `url_not_accessible` separate a block from a failed request in the Claude API's web fetch tool. The first says the URL was blocked, either by domain filtering rules (your organization's settings included) or by restrictions on Anthropic's side, such as private addresses, `robots.txt`, and URLs that appear to hold a credential you did not provide. The second says the attempt to fetch the content failed with an HTTP error.